`stop_reason: budget_reached` on the latest `session.status_idle` event means that a Claude Managed Agents session is paused at its budget. In this state, further `user.message` events return a 400, and the session resumes only when the budget is changed or removed. To read the value, list the session's events and inspect the most recent `session.status_idle`. The thin `session.status_idled` webhook payload omits it, and the session object has no `stop_reason` field.